The Fast Decision Tree of the Zoom plugin's Cobrowse runbook covers dropped sessions and production-only failures in Zoom Cobrowse. If a session drops on refresh, it says to check the reconnection window and browser privacy/cookies. If the integration works locally but fails in production, it says to check HTTPS, CSP/CORS (Content Security Policy and Cross-Origin Resource Sharing) and reverse proxy pathing.